**Q: Total beginner here. If I open the "AI Capabilities and Limitations" course on Claude Academy, am I thrown straight into next token prediction, or is there some warm-up first?**

There is an opening section before that topic. It is called "Getting started", and it holds three lessons. First comes "Intro to AI Capabilities and Limitations", second is "What We Mean by AI", and third is "How AI Gets Its Character". Only after those three does the course move on to its Next Token Prediction section. Since the whole course has 13 lessons, "Getting started" makes up lessons 1 through 3.